An IT engineer keeps a set of curl scripts that manage a Claude Enterprise organization: one syncs users, one adjusts spend limits, and one pulls analytics. While reviewing them, he notices that the company's Messages API code always sends a version header and these scripts never do.

The scripts should send it too. The `anthropic-version` header belongs on every request to these endpoints, as in the rest of the Claude API:

- the Claude Enterprise endpoints of the Admin API, covering user management and spend limits
- the Claude Enterprise Analytics API
- the Compliance API

The guides for these APIs have shown the header since September 1, 2026, so scripts modeled on earlier examples may lack it. The engineer adds `anthropic-version` to the shared function that builds request headers, so that all three scripts include it on each call.